**"No attestation event for this control today, so page someone." Reasonable rule?**

*I use missing-heartbeat alerts everywhere else and wanted the same for Security posture.*

That pattern doesn't transfer. A Security posture activity missing from your SIEM has two possible innocent explanations: it may be late, or the change may be one that the Compliance API Activity Feed does not record. Absence therefore can't tell you what happened to the control.

Write rules that fire on an activity you stored, such as an `org_security_control_attestation_updated` activity with a particular `status` or `action`, and never on the lack of one. If you want to know whether your stored activities agree with the current Security posture results, that comparison is a separate check from the detection rules.